**Q: Foundry, hosted on Azure. What are my model options if I need task budgets?**

You have six on Microsoft Foundry (hosted on Azure): Claude Opus 5.5, Claude Opus 5, Claude Opus 4.8, Claude Sonnet 5.6, Claude Sonnet 5.5 and Claude Haiku 5.5. Task budgets give Claude an advisory token allowance for a full agentic loop, and they are in beta there through the Messages API, with the `task-budgets-2026-03-13` header required.

Claude Opus 5.6 and Claude Opus 4.7 are not listed for the Azure-hosted option, and neither is any Claude Fable or Claude Mythos model. Don't confuse it with Microsoft Foundry (hosted on Anthropic), which lists 14 models for task budgets, including Claude Opus 5.6, Claude Opus 4.7, Claude Fable 5.2 and Claude Mythos 5.2.